After a merger, an auction house has one team on Azure, one on Google Cloud, and an appraiser with a single desktop server. All three run a lot-description agent on self-hosted Claude Managed Agents and need somewhere to keep uploaded photos. Each value of `files.store.backend`, the setting that turns on the Files API, comes with its own location keys.

| Backend | Keys to set |
| --- | --- |
| `azure` | `files.store.azure.account` (storage account) and `files.store.azure.container` (a container in that account) |
| `gcs` | `files.store.gcs.bucket` (bucket name) |
| `directory` | `files.store.directory.path` (directory path) |

None of these keys has a default. The appraiser has to create the directory beforehand, because the path must point to one that exists, and `directory` is meant for servers on one host. The two cloud teams also need `store.backend: postgres`.